Rafael, who automates reports for a furniture wholesaler, has two pieces sitting in his Python file: a list describing the fields he wants back, and a prompt containing a supplier's email. He has not worked out how to send both to Claude in one call.

The Anthropic Python SDK's `client.messages.create` method takes them together. The April 2024 Claude Cookbook recipe on extracting JSON with tool use sends its requests this way:

```python
from anthropic import Anthropic

client = Anthropic()
MODEL_NAME = "claude-haiku-5-5"

response = client.messages.create(
    model=MODEL_NAME,
    max_tokens=4096,
    tools=tools,
    messages=[{"role": "user", "content": query}],
)
```

Here `tools` is the list of custom tool definitions, each with an `input_schema` describing the desired JSON, and `query` is the prompt string, sent as a single user message. The recipe sets `max_tokens` to 4096. Rafael's field list becomes `tools`, and his prompt becomes `query`.